Claude Tag has a memory, which holds the important details and saved instructions that Claude gathers while following a channel in a team workspace like Slack. Anyone can read that memory, and anyone can update it, by tagging Claude in the channel. Claude Tag is available for Team and Enterprise accounts.